Chidi, a technical writer, likes to separate parts of his long instructions with horizontal rules made of three dashes. He puts such instructions in a Claude Code plugin's settings file and wants the script to read them intact. The trouble is that those dashes look like the markers around the YAML frontmatter. The plugin-dev toolkit's plugin-settings reference warns that this extraction command assumes exactly two `---` markers:

```bash
sed -n '/^---$/,/^---$/{ /^---$/d; p; }'
```

For extracting the markdown body, the text after the frontmatter, the reference recommends `awk` instead, which it says handles `---` appearing in the body:

```bash
awk '/^---$/{i++; next} i>=2'
```

The command counts marker lines and prints the other lines from the second marker onward. The ralph-loop plugin reads its prompt this way.